`/usr/libexec/claude-desktop-ssh` holds the remote server and Claude Code when they are preinstalled on a Linux host for Claude Desktop SSH remote sessions, and it has strict permission rules. Root owns both files and every parent folder, and no group or other account can write to any of them. SSH users can enter the folders and can read and run both files. Each program is a regular file with no setuid bit, setgid bit or file capabilities. Neither the folder nor anything inside it is a symbolic link.